**Q: Azure hands me a token with no complaints, yet Anthropic's federation rule doesn't match my `oid`. I triple-checked the GUID in the rule. What else?**

Check which identity the token belongs to. On an Azure resource with more than one user-assigned managed identity, the token request selects one through `client_id=<IDENTITY_CLIENT_ID>`. Omit it while a system-assigned identity is also enabled, and the request silently falls back to that system-assigned identity. The token then carries a different object ID, so the `oid` match in your Claude API federation rule fails.

With no system-assigned identity, the symptom is louder: the token request fails outright as soon as a second user-assigned identity is attached. Azure recommends always specifying `client_id`.